**Custom media pointers in `ZoomVideoSDKSessionContext`**

`ZoomVideoSDKSessionContext`, the struct given to `joinSession` in the Zoom Video SDK for Linux, carries four pointers for custom media. `externalVideoSource` points to an `IZoomVideoSDKVideoSource`, a video source for injection. `virtualAudioMic` points to an `IZoomVideoSDKVirtualAudioMic`, a virtual microphone for injection. `virtualAudioSpeaker` points to an `IZoomVideoSDKVirtualAudioSpeaker`, a virtual speaker for headless use, and `preProcessor` points to an `IZoomVideoSDKVideoSourcePreProcessor` for video preprocessing.

```cpp
IZoomVideoSDKVideoSource* externalVideoSource;
IZoomVideoSDKVirtualAudioMic* virtualAudioMic;
IZoomVideoSDKVirtualAudioSpeaker* virtualAudioSpeaker;
IZoomVideoSDKVideoSourcePreProcessor* preProcessor;
```